# Decision guide: which content capture setting controls a Cowork session?

Organizations on Team and Enterprise plans that export Cowork events through OpenTelemetry have two controls over event content: the **Content capture** checkboxes in **Organization settings > Data and privacy**, and the `otlpContentCapture` key deployed to each device. Where a session runs and where it starts determine which control to adjust.

**Is it on a third-party deployment?** Only the key applies.

**Does it run on the user's computer?** Both the checkboxes and the key apply.

**Does it run in the cloud?** Look at where it starts. From the web or the mobile app, the checkboxes alone apply. From Claude Desktop, the checkboxes apply, and the key joins them only when Claude Desktop sends the key's list as the session starts. A session that begins without that list follows just the checkboxes.

**Is it a scheduled task in the cloud?** A run that starts its own session follows the checkboxes and disregards the key, and it carries metadata only if no selection is saved. A run that continues an existing session carries whatever that session carries.

**Is it a chat in the unified Claude experience?** The checkboxes apply, and the selected content can appear from the chat's first message. Some chats, Incognito chats among them, emit no events. For a record of chats, use the Compliance API, which requires an Enterprise plan.

One more condition covers cloud sessions and chats: they send events only to a collector that meets the collector requirements for cloud sessions. Among these, the collector must be reachable from the public internet, and its URL must start with `https://`.